A gardening app lets people ask why their plants look sick, but it accepts only text. Users type descriptions like "yellowish spots, sort of round," and the developer has been adding form fields for leaf color and shape to squeeze out more detail.

Vision on Claude Platform lets Claude read and analyze images that are sent to it. The app can add a photo upload and send the picture of the leaf to Claude along with the user's question, so Claude works from the image itself.

Reading is covered as well as analysis, so a photo of a seed packet or fertilizer label can be sent the same way. Vision is one of the platform features that work across Claude Platform's APIs.